`error.type` is normally the field to match on in Compliance API errors, together with the HTTP status, but it falls short for 503s from the local session endpoints. Local sessions are those that run on users' machines. Four different conditions all report `overloaded_error` there, so the message text has to separate them. Look for one of these phrases:

```text
index is temporarily unavailable
Captured content
retention overrides
tags of one or more sessions
```

This is one of the few Compliance API cases where reading the message is necessary.